One default holds everywhere the model runs: `high`. Whether a developer works in Claude Code, calls the Messages API or uses another surface, that is the value Claude Opus 4.8 starts from for its `effort` parameter, the setting for how much effort goes into a response. Anthropic lists this uniform default among the developer notes in its changelog entry for Claude Opus 4.8.